After a 401, 403, or 404 from an attempt to list Safety Cases on Claude Platform, rule out a truncated key first, then make another Console Admin API key and try once more. Should the replacement still draw a 403 or 404, the beta Safety Cases API isn't available to that organization. A 200 is a pass even when nothing is listed. The Python SDK check reads the key from the `ANTHROPIC_ADMIN_KEY` environment variable:

```python
import os
import anthropic

client = anthropic.Anthropic(api_key=os.environ["ANTHROPIC_ADMIN_KEY"])

for case in client.beta.compliance.review.cases.list(limit=100):
    print(case.id, case.status.type, case.updated_at)
```